Outside the customer's bucket, for as long as 29 days, is where Anthropic keeps the prompts and responses of batched Claude requests, which makes them ineligible for Zero Data Retention (ZDR). This limit concerns the Batch API in workspaces that use Enterprise Frontier Safeguards (EFS, in beta), and only organizations allowed to batch there meet it, since some can't. Individual Messages API requests remain an option for both groups.